**Telling one failed create from another**

Priya maintains a shell script that sets up a separate area on the Claude API for each new team at her logistics company. When a call fails, the script logs only the HTTP status, and several different problems all show up as 400.

The Create Workspace endpoint, `POST /v1/organizations/workspaces`, puts its endpoint-specific error code in the response body at `error.details.error_code`. Values such as `workspace_policy_violation` and `key_profile_mismatch` share status 400, so the code is what separates them. If Priya saves the response to a file, she can read the code with:

```bash
jq -r '.error.details.error_code' response.json
```

Her script also needs a fallback branch. Like any method on the Claude API, Create Workspace can return the general HTTP errors as well as its own codes.